**What the Compliance API tells you about each role**

Someone building a table of an organization's roles from the Claude Compliance API can fill five columns per role. What the role is called comes from the string `name`, and the text describing it comes from the string `description`. The identifier is in `id`, the creation time in `created_at`, and the last update time in `updated_at`. These five fields make up every object in the `data` array of List Compliance Roles (`GET /v1/compliance/organizations/{org_uuid}/roles`).